**Q: Evaluating Claude Code comes down to checking the underlying model's benchmark scores, doesn't it?**

Anthropic says it doesn't. Its May 14, 2026 article on large codebases calls the idea that Claude Code's capabilities are solely defined by the model "one of the most common misconceptions" about the product. Teams tend to focus on a model's benchmarks and on how it performs on test tasks. Anthropic argues that in practice the harness, meaning the ecosystem built around the model, determines how Claude Code performs more than the model alone. The harness is made of CLAUDE.md files, hooks, skills, plugins and MCP servers, which teams configure for their own codebase.